Uploading two files with the same name into one chat must not make them collide, and the resulting paths should still be easy to read. Anthropic's assistant-ui × Claude Managed Agents quickstart meets both goals by placing every attachment at `/mnt/session/uploads/<file_id>/<name>`, using the id for uniqueness and the basename for legibility. Left unset, the location would be just `/mnt/session/uploads/<file_id>`. The parameter that controls it takes an absolute in-container path and is called `mount_path`, passed to `sessions.resources.add`.